The third rung of the Connector options step, part of the `onboarding` skill in the Claude for Manufacturing plugin, covers a system that has no MCP server. It reports two things. One is the access tier that the plugin's registry lists for that kind of system: REST API, OData, SQL or export. The other is what the `custom-connector` skill would need from the plant to build on that tier, such as an API user, a read-only database view or an export path.